**Which `display` settings for Claude's thinking are gated behind a beta header?**

Two of the four. `display`, an option in the Messages API `thinking` field, selects the text that thinking blocks hold.

| Value | Beta header needed |
| --- | --- |
| `"summarized"` | None |
| `"omitted"` | None |
| `"updates"` | `thinking-display-updates-2026-08-18` |
| `"titles"` | `thinking-display-titles-2026-12-01` |

The two betas have separate headers, so send the one that matches your value. The thinking type matters too. `display` goes with `"adaptive"` or `"enabled"`, and pairing any of the four values with type `"disabled"` or `"between_tools"` returns a 400 error, header or not.